Delete a Claude API user profile that has an open ban, and the ban ends along with any other open action, without a webhook event marking the resolution. Compare the other two endings: Anthropic resolving the action, or its `expires_at` time passing. Those are the triggers defined for `user_profile.enforcement_action_resolved`, an event type in the organization webhooks beta that Anthropic doesn't currently send.